The study sponsor's duties after an unanticipated adverse device effect are set out in the device-protocol example text of the clinical protocol template in Anthropic's clinical-trial-protocol skill. The sponsor is responsible for conducting an evaluation of the effect. It reports the results to the Food and Drug Administration (FDA), to all reviewing Institutional Review Boards (IRBs) and to participating investigators within 10 working days after first receiving notice of the effect. Thereafter, it submits such additional reports concerning the effect as the FDA requests.